**Models tab of a custom role**

The Models tab in the role editor controls model access for a custom role on a Claude Enterprise plan. There you select which models the role can use. Three further settings are optional: a maximum effort level set per model, a default model for the role, and a default effort level for the role. Like the rest of a custom role, these choices affect only members whose role is set to "Custom."